**Alerts that went silent after an upgrade**

An on-call engineer watches the logs of her company's Claude Code self-hosted runner. Two alerts search for the phrases `may be severed` and `NOT reaching the child`. Since the latest upgrade neither has fired, and she isn't convinced that everything has become healthy.

The alerts can't match anymore. Claude Code 2.1.352 (December 17, 2026) made a breaking change to the self-hosted runner's log text and removed both phrases. Alerts need updating to look for `WARNING` lines that contain `NOT delivered` or `never acked`.

She can test a new pattern against a saved log file before editing the alert rules:

```
grep WARNING runner.log | grep -E "NOT delivered|never acked"
```